An application can't recover Claude's output by inspecting the value that a paused Messages API turn returns for resuming. No holder of that value can read the output inside it. Its use is to go back to the API in a later request, alongside the complete blocks, so the turn can go on. This opaque value is the resumption token, part of the Resumable Messages beta on Claude Platform.